Streaming methods on mod nouns arrived in Claude Code 2.1.333. Mods are plugin code that extends Claude Code, and a mod can provide nouns that other mods call. A streaming method on such a noun is written as `async function*`, and if it has a second parameter with no default, that parameter is handed `{ signal }`. The release also gave `/plugin` a `Used by` row, which lists the mods that call a noun a mod provides.